**Q: I want Claude Tag's Datadog access locked to `GET` requests. Where's that setting?**

Edit the connector's credential. Go to **Organization settings > Claude Tag > Claude's connectors** and click your Datadog connector. In the **Access from** table, find the credential's row, open its menu, and click **Edit**. There you can restrict the connector further, including to `GET` only. The same place works in the other direction: if Claude needs a Datadog route that the connector's initial read and query path prefixes don't cover, you allow it there.